**Rendering Carbone templates through the Carbone API**

Rendering a template via the Carbone API is something Claude can do under a stated condition, according to a listing in the Claude plugin marketplace. Two pieces are used together. One is the Carbone MCP server. The other, which has to be paired with that server for rendering, is the Carbone Skill, the official reference for the Carbone declarative templating language.